How long Claude Desktop on 3P tolerates a quiet stream from a gateway depends on what the gateway sends. Without response headers, an attempt lasts no longer than 15 minutes before failing. Without keep-alive pings, an attempt fails roughly a minute after the configured silence period has passed. With pings, whether SSE `ping` events or `:` comment lines, the session first waits about five minutes or longer and then adds the configured seconds. That configured number is the value of `inferenceStreamIdleTimeoutSec`, a key that applies to the Gateway provider only.